Before choosing a model, the owner of a spreadsheet-formula assistant wants to compare monthly bills for quicker output at about 10 million input and 2 million output tokens. Fast mode, requested with `speed: "fast"`, has these prices per million tokens (MTok):

| Model | Input | Output |
| --- | --- | --- |
| Claude Fable 5.2, Claude Mythos 5.2 | $16 USD | $80 USD |
| Claude Opus 5.6, Claude Opus 5.5 | $8 USD | $40 USD |
| Claude Opus 5 | $10 USD | $50 USD |

That volume costs $320 on Claude Fable 5.2 or Claude Mythos 5.2, $160 on Claude Opus 5.5, and $200 on Claude Opus 5, before prompt caching or data residency multipliers. Fast mode on Claude Opus 5 is in research preview. For Claude Opus 5.6 it is offered on Claude Models on Google Cloud, both Anthropic managed and Google managed. On the Google managed platform, Google Cloud sets the fast mode prices.